**When Claude delegates to a subagent during `claude -p`, what value shows up in `parent_tool_use_id`, and do the messages arrive live?**

A run that Claude starts with a tool call carries that tool call's ID. In Claude Code's `stream-json` output, if Claude calls the Agent tool from the main conversation, the subagent's messages have the ID of that Agent `tool_use` block in `parent_tool_use_id`. If Claude calls the Skill tool for a forked skill (a skill that runs in a subagent) from the main conversation, the value is the ID of that Skill `tool_use` block.

In both cases the messages arrive while the subagent or forked skill works. The Skill tool case needs v2.1.86 or later for `tool_use` and `tool_result` blocks, and v2.1.265 or later for the first `user` message and the text and thinking blocks.